**I'm new to SSO setup. Writing group rules for our self-hosted Claude Managed Agents server looks tedious, so can I just give everybody a fallback role?**

You can, with `default_role`, under one condition. Each entry of `auth.issuers`, the list of OpenID Connect issuers whose tokens the server accepts, should set `roles`, `default_role`, or both. `roles` maps groups to a role of `admin`, `developer` or `user`. `default_role` is what a caller gets when none of their groups matches a `roles` entry, and it has no default value.

Before setting it, ask who can obtain a token for the audience that the entry accepts. Use `default_role` only if every one of those people should have access to the server. If some shouldn't, leave it unset and write `roles` entries for the groups that should.